**Q: I run Claude Code on an API key. Will it cut me off at some point, and how do I see what I'm spending? Last week's number surprised me.**

API key users of Claude Code have no usage cap, so nothing cuts you off; the account is charged per token for what it uses. To watch spend, run `/cost`, which shows the current session's token and dollar usage under API billing, and check your Console or cloud-provider dashboard.

As for the surprise, unexpectedly high numbers almost always trace back to very long sessions that were never cleared, since every previous message is resent on each turn. Running `/clear` between tasks starts a fresh conversation. It can't be undone, so copy out anything you still need first.